**Q: With Claude Enterprise Inference hooks, I assume fail closed means no unchecked file ever gets through, and fail open means files are never refused. Is that strictly true?**

Not strictly. When your AI security server can't deliver a verdict, the **Failure handling** **Mode** applies to files as expected: **Block the request** (fail closed) refuses the file, and **Allow the request** (fail open) lets it proceed. Two exceptions exist. In some failures, a file can be refused under either setting, even when file checks (a beta feature) are off. And if Anthropic can't read whether your organization may use Inference hooks, a file proceeds unchecked under **Block the request**, and your size limit doesn't apply.